A call span, meaning the OpenTelemetry span of a call that the API runs, isn't confined to the gaps between model requests. In Claude Managed Agents sessions with async tools, which are part of the beta with the header `managed-agents-2026-04-01`, such a span can overlap model requests in time. It is also a child of the turn span in which the call runs. Scripts, and calls without an event, have no span, so they show no overlap in a trace.